**`system.message` after `user.message` at `requires_action`**

`system.message` can follow a `user.message` in the same request while a Claude Managed Agents session with async tools is at `requires_action`. Except after some stops, the message does not answer or cancel an open call. Some other requests are still refused with a 400 in that state, among them a `user.define_outcome` and a `user.message` combined with a `user.interrupt` in one request. A `user.message` also gets a 400 when the session is at its budget.